A web developer for a university runs two kinds of sessions. Seminars just need five interchangeable groups, while the career fair needs groups labeled by department. Both cases use one Zoom Web SDK method, `ZoomMtg.BreakoutRoom.createBreakoutRoom`, which creates breakout rooms, the smaller groups within a meeting. The Breakout Rooms reference in the Zoom plugin from Anthropic's knowledge-work-plugins repository shows that the shape of `data` decides the result.

A number creates that many rooms with auto-generated names (Room 1, Room 2, etc.):

```javascript
ZoomMtg.BreakoutRoom.createBreakoutRoom({
  data: 5,
  success: (response) => console.log('Rooms created:', response),
  error: (error) => console.error('Error:', error)
});
```

An array of objects creates named rooms:

```javascript
ZoomMtg.BreakoutRoom.createBreakoutRoom({
  data: [
    { name: 'Engineering' },
    { name: 'Design' },
    { name: 'Product' }
  ],
  success: (response) => console.log('Rooms created:', response),
  error: (error) => console.error('Error:', error)
});
```

The seminars get the number form, and the career fair gets the array.